A refrigeration contractor has set aside an afternoon to get his work orders flowing into Claude, and he doesn't want to learn at four o'clock that it was never possible on his account. The build-connector skill in Anthropic's Small Business plugin guards against that outcome. It notes that API access is frequently gated to higher subscription tiers, and that building against an API the owner cannot use wastes an afternoon and happens often. The failure it describes is reading the docs, building the connector, and discovering at test time that the token endpoint returns 403. Claude is told to ask about the plan before building, as in the skill's sample wording:

```
One thing before I build: ServiceTrade puts API access on Pro and above.
Which plan are you on?
```